# Field guide: Claude Code tools that belong to one feature

Five of Claude Code's built-in tools serve a single command, mode, or feature. When one of these names shows up in a session, it tells you which feature is active.

**`ReportFindings` points to a code review.** Claude calls it when active code-review instructions say to. The output is a structured list for Claude Code to render, and each entry holds a file, a summary, and a failure scenario. A `category` slug such as `correctness` or `test-coverage` is optional.

**`ScheduleWakeup` points to a self-paced `/loop`.** As each iteration finishes, Claude uses it to set the next one for a time from one minute to one hour away. A call with `stop: true` cancels the pending wakeup and ends the loop. Stop hook input lists a pending wakeup in `session_crons`.

**`ShareOnboardingGuide` points to `/team-onboarding`.** After the guide is written, the tool uploads `ONBOARDING.md` and hands back a share link, which teammates open in Claude Code. It is for claude.ai subscribers on Team and Enterprise plans.

**`REPL` points to Code Mode.** The JavaScript that Claude writes in Code Mode runs through this tool, and the tool is unavailable when Code Mode is off.

**`Workflow` points to a dynamic workflow.** A dynamic workflow is a script that orchestrates many subagents, which are helpers with their own context windows, in the background. It returns one consolidated result.